Claude for Excel comes with best practices for checking its work. Always review the changes before finalizing work, and verify that outputs match the organization's standards and the user's own judgment. These guidelines apply to the add-in that brings Claude into Excel to adjust assumptions, debug errors, and build or populate models on Pro, Max, Team, and Enterprise plans.